Onboarding week at a bioinformatics lab means updating a few dozen Claude Managed Agents environments, one per research group. The lab's Python script fires the updates from twenty parallel workers, a setting that worked well for its session calls, and it now runs into `429` responses.

Environments have the tightest limits among the Managed Agents (beta) endpoint groups. All operations on them are limited to 60 requests per minute per organization, with a maximum of 5 concurrent. Because the limit covers every operation, calls such as `client.beta.environments.list` and `retrieve` count along with `create`, `update`, `archive` and `delete`. By comparison, Agents, Sessions and Vaults allow 300 creates and 600 other requests per minute, with no concurrency maximum listed.

The script should use at most five workers for environment calls and pace them to stay within 60 per minute across the organization.